# Decision guide: what to change, and who changes it, when Claude Code's sandbox blocks a host

In Claude Code with Bash sandboxing, a command that cannot connect to a host (a website or server) calls for two checks: did you allow the host, and does the program use the sandbox network proxy? For `Connection blocked by network allowlist` or `CONNECT tunnel failed, response 403`, begin by adding the host to `sandbox.network.allowedDomains`. Should the failure continue, have Claude report the proxy's reason for refusing, and choose from this table.

| Proxy's reason | Who acts | Action |
| :- | :- | :- |
| `host is on the deny list` | You, unless the setting is locked | Remove the host from `sandbox.network.deniedDomains`, or remove its `WebFetch(domain:...)` deny rule |
| `not in this command's allowed_domains` | Claude, at your request | In the auto permission mode, rerun the command with the host in its `allowed_domains` parameter |
| `only managed settings can add it` | An admin | Add the host to managed settings |

**Which file should hold your change?** If your organization requires Bash sandboxing, put it in `~/.claude/settings.json`. Claude Code can ignore edits in a project's `.claude` settings files when sandboxing is required.

**Is the setting locked?** A setting that managed settings lock can be changed only by an admin, meaning the person who edits managed settings.